When a user sends a message while a slow tool is running in the background, an async tool loop on the Claude Messages API should stop waiting. The loop can be waiting in two places, and both need this behavior. One comes after Claude has ended its turn with a call still running, where Anthropic's tutorial program waits up to 30 minutes. In the other, Claude has called only the `wait` tool and the loop is delaying its answer until a result arrives or time runs out, which is called holding the wait call.